**Finding out which agent and model a thread uses**

*When I list a Managed Agents session's threads, I figured I'd only get an agent ID for each and have to look the rest up. Is the model in there anywhere?*

You get more than an ID. In the example response for List Session Threads (`GET /v1/sessions/{session_id}/threads`, Claude API beta), each thread has an `agent` object with `type: "agent"` and an `id` prefixed `agent_`. It contains `name`, `description`, `system`, `version`, `execution_identity` (for example `{"type": "service_account"}`), `mcp_servers`, `skills`, `tools` and `model`.

The `model` field is itself an object:

```json
"model": {
  "id": "claude-opus-5-5",
  "effort": {"type": "low"},
  "inference_geo": "inference_geo",
  "speed": "standard"
}
```

Read the model name from `agent.model.id`. The `effort`, `inference_geo` and `speed` settings sit beside it.